**New to this: after all the latency tests, do I simply pick whichever setup was fastest?**

Only from among the eligible ones. In a measured latency search on the Claude API, a candidate is a configuration (a model, effort level and thinking setting) together with the combination of other changes it carries. It's eligible when three things are true: it clears the quality bar on your eval, it holds any limit you set on the second wait (a wait tracked besides the one being shortened), and it sits within the cost limit per task. That cost limit is separate from the budget you approved for measuring. Speed ranks candidates only after these checks.